# Briefing: Stops and Resumption Types in the Claude API Beta Messages Reference

**Stop types.** The beta Messages API has two ten-member types about stops. `BetaStopDetails` is a union of ten types; three of them are `BetaRefusalStopDetails`, `BetaPauseStopDetails` and `BetaMaxTokensStopDetails`. `BetaStopReason` is a set of ten string values that includes `"end_turn"`, `"max_tokens"` and `"stop_sequence"`.

**Whether a stop has a token.** `BetaStopDetailsResumption` answers this with one of two objects. `BetaResumptionAvailable` means that the stop has a token. `BetaResumptionUnavailable` means that it has none, and it looks like this:

```json
{"type": "unavailable"}
```

**Refusals.** Refusal stops have a separate union, `BetaRefusalStopDetailsResumption`. It shares `BetaResumptionUnavailable` with the general union, but its other member is `BetaResumptionAvailableOnOtherModel` instead of `BetaResumptionAvailable`.

**The resumption parameter type.** `BetaResumptionParam` has two alternatives, `BetaResumptionEnabled` and `BetaResumptionDisabled`.

**Errors.** Five error details objects concern resumption, and each one is identified by its `error_code` field:

| Object | `error_code` |
|---|---|
| `BetaResumptionRequestChangedErrorDetails` | `resumption_request_changed` |
| `BetaResumptionTokenCheckUnavailableErrorDetails` | `resumption_token_check_unavailable` |
| `BetaResumptionTokenInvalidErrorDetails` | `resumption_token_invalid` |
| `BetaResumptionTokenRequiredErrorDetails` | `resumption_token_required` |
| `BetaResumptionTokenUnusableErrorDetails` | `resumption_token_unusable` |

Four of the five codes begin with `resumption_token_`, and `resumption_request_changed` is the only one without that prefix. Error-handling code that matches on the prefix `resumption_token_` would miss it, whereas the shorter prefix `resumption_` covers all five.